**The resuming request repeats `model` and `fallbacks`**

A resuming request, which continues a paused turn under Resumable Messages (Claude API, beta), carries unchanged `model` and `fallbacks` values when the turn uses server-side fallback. Those values don't need adjusting to reach the right model. Whichever model paused is the one that continues the turn, and this holds even if the fallback model was the one writing when the pause came.